**Using the same model every session, or switching models**

A developer who wants Claude Code to start every session on one particular model can record that model as the default in the settings file `.claude/settings.json`. Switching to a different model is done interactively from a picker inside Claude Code. The slash command that brings up this picker is `/model`.